**Q: Firm-wide trends versus one client's sentiment: where does each go in the `/pre-meeting` doc?**

They go in different sections. When the meeting-intelligence connector (for example Zocks) has an insights tool, the `/pre-meeting` skill in the Claude for Financial Advisors plugin tells Claude to layer firm-level insights separately. Firm-wide trending topics, sentiment and referral opportunities belong in the prep doc's Talking Points section. They aren't folded into Since We Last Met, because they are distinct from "what changed for this household." A household-scoped insight or sentiment result from the same tool, tied to the specific client, is not a firm trend, so it goes to the Relationship Signals section instead.